**Is there a way to have Claude Code use Opus just for planning and Sonnet for everything else?**

That is what Opus Plan Mode does. Claude Code 1.0.77 added it as a new setting in the `/model` command: Opus runs only while you are in plan mode, and Sonnet runs otherwise. You reach the setting by typing:

```
/model
```

A few releases before the setting appeared, Claude Code 1.0.69 had upgraded Opus to version 4.1. The model upgrade therefore came first, in 1.0.69, and the split between Opus for plan mode and Sonnet for the rest followed in 1.0.77.